A scheduling software vendor's organization is on a HIPAA-ready Enterprise plan. Its administrator wants to give a team lead limited, read-only access to the security review page in claude.ai, but she scrolls through a custom role's **Admin permissions** tab and cannot find the setting a friend described.

The missing piece is the **Security posture** row, which holds the **Can view** and **Can manage** settings. That row is not available in organizations on a HIPAA-ready Enterprise plan.

When custom roles have no **Security posture** row, only three kinds of role give access to the Security posture page: **Owner**, **Primary owner**, and custom roles with **Owner access**. All three also allow attesting, clearing attestations, and turning the page off and on, so none of them is read-only. The administrator's choice is between one of those roles and no access. Any of them works only if Security posture is available to the organization.